**I got a checkpoint signature failure from `axt-verify`, plus several short hex strings. How do I tell an outdated binary from real trouble?**

Those strings are key hashes of 8 hex digits. `axt-verify` prints one for every signature on the served checkpoint (the signed summary of your Access Transparency transparency log, which is in beta) and one for the trusted key whose signature is missing or invalid.

Look each up in Anthropic's published key fingerprints and find the ECDSA key listed as signing on the run date. On a planned rotation's switch date, use the old or new key, whichever the checkpoint names. If the checkpoint has that key's hash while `axt-verify` trusts a different ECDSA key, install the release carrying the signing key. Anything else, an unlisted hash included, is a security finding.